PreToolUse is the hook type that the claude-automation-recommender skill recommends for protecting files and code in Claude Code. The skill, which ships in the claude-code-setup plugin of anthropics/claude-plugins-official, lists three cases. If `.env` files are present, it recommends a PreToolUse hook that blocks `.env` edits. If lock files are present, it recommends one that blocks lock file edits. For security-sensitive code, the recommended PreToolUse hook requires confirmation rather than blocking. Hooks are automatic actions that run on tool events.